**I assumed the system message in an Anthropic deployment's initial events could hold an image or a PDF, like the user message can. Is that how the Terraform data source models it?**

No, the system message is text-only. In the `anthropic_beta_deployment` data source of the Anthropic Terraform provider, `initial_events` lists the events sent to each new session, and `initial_events.system_message.content` is a list of system content blocks to append. The only block attribute there is `text`. That attribute contains one string, also named `text`, which holds the text content, so the full schema path is `initial_events.system_message.content.text.text`. The `document` and `image` blocks appear under `initial_events.user_message.content` instead.